Splitting readable review material from encrypted safety data across two buckets can leave the second bucket without its Transcripts and Safety Cases, and the configuration may still save successfully. Plan on one bucket instead. For a Claude workspace on the beta Enterprise Frontier Safeguards (EFS) offering that uses both selections, point **Sealed Safety Data storage** and **Safety Case and Transcript storage** at an identical bucket.